The source map of the Zoom Phone skill, in the partner-built Zoom plugin for Claude (anthropics/knowledge-work-plugins on GitHub), pairs five topics with the skill documents that cover them. App setup and OAuth map to `SKILL.md` and `environment-variables.md`. Smart Embed lifecycle and events map to `examples/smart-embed-postmessage-bridge.md` and `references/smart-embed-event-contract.md`. The call handling admin API maps to `references/call-handling-patterns.md`, the API and webhook migration timeline to `references/deprecations-and-migrations.md`, and CRM sample validation to `references/crm-sample-validation.md`.